**Q: Staging and production share one rule**

*We wrote a single federation rule that spans our staging and production workspaces. When the pipeline runs the Anthropic Terraform provider, how does it know which of them I mean?*

You tell it in the federation profile, the `configs/<name>.json` file in the configuration directory that names your Workload Identity Federation rule, service account, organization and token file. Whenever the rule covers more than one workspace, or all workspaces, the `workspace_id` setting in that profile file names the workspace to use. For your staging job, put the staging workspace's ID in `workspace_id`, then set `ANTHROPIC_PROFILE` to that profile's name so the provider picks it up. This applies to credentials for the Claude API.